No APIs should be called in a Zoom Virtual Agent integration until the SDK is ready, according to the `build-zoom-virtual-agent` skill in the Zoom plugin, a partner-built Claude plugin in Anthropic's anthropics/knowledge-work-plugins repository. In the skill's lifecycle, this wait comes right after the SDK is initialized in a web or WebView container. An integration can do it in either of two ways, by the event on the first line or the call on the second:

```
zoomCampaignSdk:ready
waitForReady()
```